Fast mode for Claude Fable 5.2 (`claude-fable-5-2`) and Claude Mythos 5.2 (`claude-mythos-5-2`) delivers up to 2.5x faster output and is billed at premium pricing. It launched on November 9, 2026, for Messages API requests. The platforms that offer it are the Claude API, Claude Models on Google Cloud (Anthropic managed), Claude Models on Google Cloud (Google managed), and Microsoft Foundry. On Microsoft Foundry, fast mode is a separate deployment.